A high school teacher, Mr. Okafor, set up two things in Claude: his course syllabus, uploaded to a project, and a saved routine for building quizzes. He noticed that Claude used the syllabus in every chat there, but followed the quiz routine only when he asked for a quiz, and he wondered whether something was broken.

This is how the two features in the Claude apps differ in persistence. Knowledge in a Project is available across all chats in that project. A Skill's instructions are applied when the skill is invoked, and Claude selects skills automatically based on the request. When a skill is in use, it is mentioned in Claude's chain of thought. If the quiz skill never appears, he can open Customize > Skills, click it, and check the switch at the top of its page.